**Q: I'm porting our Zoom Video SDK command channel code from Windows to Linux. I believe I can drop the wide strings and pass ordinary UTF-8 instead. Is that correct?**

That's correct. The Linux command channel guide in the partner-built Zoom plugin (in Anthropic's knowledge-work-plugins repository) lists the string type under its key differences from Windows. On Linux, strings are `const char*` encoded as UTF-8. On Windows, they are `const wchar_t*` wide strings.

For the Linux port, this means a `std::string` can be handed to the channel through `c_str()`, and a received command can be copied straight into a `std::string`. The plugin's `CommandHandler` example does both:

```cpp
ZoomVideoSDKErrors err = m_cmdChannel->sendCommand(nullptr, command.c_str());

// In OnCommandReceived(IZoomVideoSDKUser* sender, const char* command):
std::string cmdStr(command);
```